# Four Mistaken Assumptions About Claude API Requests

**"If I leave out `thinking`, the model will not think."** That holds on Opus 4.8 and Opus 4.7, where a request without the parameter runs with no extended thinking. On Claude Opus 5, Opus 5.5, Opus 5.6 and Sonnet 5.6, the omission has the same effect as sending `{"type": "adaptive"}`, so adaptive thinking runs.

**"Empty thinking text means my request is broken."** On Opus 4.7 and later, Sonnet 5 and later, Fable 5/5.1/5.2 and Mythos 5/5.1/5.2, empty text is the default. The `display` setting in the `thinking` object defaults to omitted on those models. A summary comes back once the request asks for it, as in this Python argument:

```python
thinking={"type": "adaptive", "display": "summarized"}
```

**"`budget_tokens` is only deprecated, so it still works everywhere."** Deprecation describes Opus 4.6 and Sonnet 4.6 only, where adaptive thinking is the replacement. The field, which sets a thinking budget in tokens, draws a 400 from Claude Haiku 5.5, Sonnet 5 and later, Opus 4.7 and later, and Fable / Mythos 5/5.1/5.2.

**"I turned on prompt caching and saw no errors, so I am getting cache hits."** Prompt caching matches on the request prefix, and a changed byte invalidates everything after it. A silent invalidator is something that alters the prefix unnoticed. In Python code the known examples are a `datetime.now()` value or a UUID placed in the system prompt, `json.dumps()` output whose keys are unsorted, and a set of tools that differs between calls. The evidence is in the response: `response.usage.cache_read_input_tokens` remains zero across repeated requests whose prefixes were meant to be identical.